Faster research, less manual effort and better-informed decisions are the three benefits that one Claude marketplace listing claims for life sciences and regulatory teams, the audience its connector was built for. The listing credits these to insights it calls fast, transparent and compliant. The connector in question is Cortellis CMC Intelligence, which draws on Clarivate's regulatory CMC (chemistry, manufacturing and controls) content.